At 14:07, according to one record, an Anthropic reviewer opened a message from a moving company's quote assistant. The company's developer searches CloudTrail for a key decryption at that minute, finds none, and starts filing a bug about a phantom event.

The two records do not conflict. With customer-managed encryption keys (CMEK), keys are cached for short periods during operation, so an individual human read does not necessarily produce a distinct decryption entry in the cloud key management service (KMS) audit log. That holds for CloudTrail, Cloud Audit Logs and Azure Monitor.

Access Transparency supplies the per-access record: every human view of covered content becomes an `anthropic_access` event on the Compliance API Activity Feed, with `accessed_at` giving the time of the view. She should accept the event without demanding a matching KMS line, and use CloudTrail to confirm key usage patterns overall.